"Token Lifecycle" is a reference document in the oauth skill of the partner-built Zoom plugin, which is part of Anthropic's knowledge-work-plugins GitHub repository. It explains how Zoom OAuth tokens are created, expire, refresh and revoke, and it calls this understanding critical for building reliable integrations. Three token types are covered: the access token, the refresh token and the authorization code. The file's path in the repository is `partner-built/zoom-plugin/skills/oauth/concepts/token-lifecycle.md`.